Finding out which Zoom QSS API endpoints exist and seeing orchestration patterns are separate jobs in the Zoom plugin for Claude, found in anthropics/knowledge-work-plugins. Orchestration patterns belong to the rest-api skill's `examples/` directory, which is not canonical for path names. When the goal is discovering endpoints or taking inventory of them, the file intended for that is `skills/rest-api/references/qss.md`.